Suppose an `anthropic-beta` header value that a Terraform-managed MCP tunnel sends is no longer accepted by the API. Fix the list of values first, and after that run the following command:

```shell
terraform apply -refresh=false
```

The list in question is the optional `betas` argument of the `anthropic_beta_tunnel` resource, which belongs to the Anthropic Terraform provider.